**An itinerary agent that takes too long**

Customers of a travel planning service wait on screen while a Claude API agent researches flights and hotels. The agent is thorough, but people abandon the page before it finishes.

When wall-clock time matters, one lever is to tell Claude that time matters and show it the elapsed time as the task proceeds. In Anthropic's published runs, doing so made tasks finish sooner and cost less per task, for a small score cost. These results are directional, and figures differ by model.

The developer states that speed is important, then appends the clock as a new message after the newest user message, never by rewriting `system`. Where the model accepts a mid-conversation system message, the clock goes in one.

Since some score is given up, this is a tradeoff and not a free win. The service should compare itinerary quality, seconds and cost on its own sample trips before shipping.